An IT developer at a hotel group builds a monthly report on how many employees use each connector in Claude Enterprise. For some connectors the user columns were empty or oddly low, and now they hold larger numbers.

The change traces to a fix in the Get Connector Usage endpoint of the Claude Enterprise Analytics API. In chats reached by the session counting change, a new rule for when a chat counts as a session, two fields omitted people who had used a connector:

- `individual_auth_distinct_user_count`
- `managed_auth_distinct_user_count`

For most organizations, most of those users are now counted. Values can rise, and a former `null` can turn into a number. The fix starts with data for November 19, 2026 (UTC), so stored rows from that day on deserve a refresh. Days before it are not recounted.